An operations director oversees two factories that run different hours in different timezones but use the same shop words. She does not want to type everything twice. The config profile in the Claude for Manufacturing plugin handles this through inheritance. Values in the top-level block are shared. Values in a `### Site:` block, such as timezone, shift pattern, production day start, vocabulary or capability, are overrides and win for that site only. Whatever a block does not restate, the site inherits.

```markdown
### Site: Brantford

- **Timezone:** America/Toronto
- **Shift pattern:** two 12s - 06:00, 18:00
- **Production day starts:** 06:00
```

In the profile's example, Brantford states only these three lines. It keeps its own timezone, shift pattern and day boundary, and takes its vocabulary and capability from Fairview, the default site.